Before launch, the developer of a veterinary clinic's reminder agent kills the Node process halfway through sending a text message and starts it again. The test phone buzzes twice.

This is expected with the TypeScript reference custom tool loop for Claude Managed Agents (beta sessions API, `@anthropic-ai/sdk` 1.19.0 or later). Custom tools run in the client, and the loop rebuilds each call's state from the session's events. A tool that was running when the process died runs again after the restart, so every custom tool must be safe to repeat.

The protection belongs inside the developer's own `callTool(name, input, signal)`. For the clinic, one approach is to key each reminder on the appointment and have the sending step refuse a key that it has already handled, returning the earlier outcome as the tool's text. Read-only tools, such as looking up a pet's next visit, can repeat without harm.